**Q: My understanding is that the agent toolset configs in the Anthropic Terraform provider only cover shell and file tools, nothing for the web. Have I got that right?**

No, web tools are included. In the `anthropic_beta_agent` data source, which reads a Claude Managed Agents agent, `tools.agent_toolset_20260401.configs` has nested attributes for eight tools: `bash`, `edit`, `glob`, `grep`, `read`, `web_fetch`, `web_search` and `write`. Two of the eight, `web_fetch` and `web_search`, are the web entries you thought were missing. Each of the eight is a read-only nested Attributes object within the `configs` list. The Anthropic Terraform provider is beta pre-release software, and breaking changes may require configuration updates.